**Q: OK, our External Storage is created in the Anthropic Terraform provider. How do I get a workspace to actually use it?**

Attach the storage to the workspace. In the Anthropic Terraform provider, that is done with `inference_data_privacy` on `anthropic_beta_workspace`. The attachment is configured on the workspace side, while `anthropic_beta_external_storage` describes the storage itself, a bucket in your organization's own cloud account.

This step is what puts the storage to use. Anthropic writes inference data to the bucket from each workspace the storage is attached to, so every workspace whose inference data should land in that bucket needs the storage attached through `inference_data_privacy`.